Bedrock support for per-message effort (the Messages API beta for changing effort partway through a conversation) comes as two model lists. Amazon Bedrock covers Claude Fable 5.1, Claude Mythos 5.1 and Claude Opus 5.5. Amazon Bedrock (`bedrock-runtime`) covers Claude Fable 5.2, Claude Mythos 5.2, Claude Fable 5.1, Claude Opus 5.6, Claude Opus 5.5 and Claude Sonnet 5.6, with the beta value sent in the request body's `anthropic_beta` array. The overlap is small: just Claude Fable 5.1 and Claude Opus 5.5.